On her first day with a new laptop, a backend developer named Adaeze has AWS credentials and a freshly installed Claude Code. A colleague told her that the company reaches Claude through Amazon Bedrock, but she doesn't know which settings to write by hand.

She can let the login wizard handle it. In a terminal she starts Claude Code:

```bash
claude
```

At the login prompt she selects **3rd-party platform** and then **Amazon Bedrock**, and the wizard's prompts begin.

The work is split in two. The wizard takes care of the Claude Code side of the configuration. The AWS-side prerequisites are completed once per account: someone opens the Model catalog in the Amazon Bedrock console, selects an Anthropic model, and submits the use case form. If a teammate has already done that for the AWS account Adaeze uses, she can go straight to the wizard.